**Q: When did Anthropic first let people customize Claude 3 Haiku on AWS with their own data?**

Anthropic announced it on July 10, 2024. From that date customers could fine-tune Claude 3 Haiku in Amazon Bedrock, initially as a preview. The stated purpose was to let a business customize the model's knowledge and capabilities so that it would be more effective for specialized tasks. In that announcement Anthropic described Claude 3 Haiku as its "fastest and most cost-effective model," a description that applied to its lineup at the time of the July 2024 announcement.